Before leaving for the evening, a backend developer at a ticketing company asks Claude to audit his subagents, score the baseline and fold the first one. Under the single-agent-loop skill from Anthropic's anthropics/single-agent-loop-kit repository, that message does not remove the check-ins, the points where Claude stops for the person's decision. A request listing several steps keeps its stops unless the person says otherwise in plain words.

A stop means Claude starts no further work in that turn, not even reading for it. One answer covers one stop: "A yes to the spend is not a yes to the verdicts." Surprises, such as a task getting worse or a skipped check, go under the check-in's Found heading instead of an end summary. With nobody there to answer, Claude stops at the check-in and leaves it as the last thing written.